**Q: I assumed the company background from Task 1 of the initiating-coverage skill gets condensed into a short overview in the final report. Is that how it works?**

It isn't condensed. Task 5 (Report Assembly) of the initiating-coverage skill, in Anthropic's financial-services repository, instructs Claude to copy all 6,000-8,000 words of the Task 1 research into the final DOCX report. That research is the company research document, which the skill calls "Company 101" content, and the instruction is to use it verbatim. According to the skill, this carried-over material makes up 40-50% of the finished equity research report.